**Q: People keep saying "primary thread" about Claude Managed Agents. Is that a separate endpoint from the session's events, and what's in it?**

It's the same thing: the session-level event stream at `/v1/sessions/{session_id}/events/stream` is what Managed Agents (beta) considers the primary thread. It gives a condensed picture of what is happening across all the threads of a multiagent session.

Condensed means some detail is left out. For subagents, the primary thread shows when their work starts, when it ends, and blocking events such as a tool permission request. Their full activity doesn't appear there.

The second view is the session thread. Each agent works in its own, and that's where you look to examine what one particular agent did. Use the primary thread to follow the session overall, and a session thread for a closer look at a single agent.